**Accidentally destroyed the Claude Tag workspace resource**

> Panic mode: a colleague's cleanup run destroyed our Slack workspace resource in Terraform. Have we lost Claude's workspace configuration?

Your configuration is intact. When Terraform destroys an `anthropic_beta_claude_tag_slack_workspace` resource, the workspace stays in Claude Tag (Claude in Slack) and so do its settings.

Be careful when you bring it back under Terraform. Because the workspace is already set up, import it or write every setting you want to keep, since a first apply permanently clears stored settings missing from `settings`. This resource belongs to Anthropic's Terraform provider and calls the Claude Tag API, a beta that only Claude Enterprise organizations can use.